**Q: I've run eval harnesses before. How is testing laid out in what launch-your-agent generates?**

The `evals/` folder inside `./my-agent/` holds what Anthropic's launch-your-agent skill calls the golden set. Each test case has its own folder containing `input.*` and either `expected.md` or a known-good artifact. A script named `run-evals.sh` loops over the cases. For each one it creates a Claude Managed Agents session and sends the kickoff, then collects the `outcome_evaluations[]` verdicts and the usage. Results are written to a file named for the agent version:

```
evals/results-<agent-version>.json
```

In the skill's sequence, case 1 becomes the input for the first launch, and the remaining cases are held back until a version passes.